**Q: We already have a wiki full of half-finished process pages, and I'd hate to add yet another duplicate. Does the Operations plugin's `/process-doc` do anything about that?**

It does, provided a knowledge base connector is connected. The `/process-doc` skill in Anthropic's Operations plugin refers to that connector with the placeholder `~~knowledge base`. When one is available, the skill gives Claude two instructions. The first is to search for existing process documentation so that it can be updated rather than duplicated. The second is to publish the completed standard operating procedure (SOP) to your wiki. Both depend on the connection. The command also works standalone, and in that case you can paste your existing docs as the input.